**I spotted a token starting with `sk-ant-oat01-` while debugging our federated service. What is it, and what had to pass for Anthropic to issue it?**

That is the short-lived access token minted by a Workload Identity Federation exchange, in the form `sk-ant-oat01-...`. It acts on behalf of the service account (a named, non-human identity in your Anthropic organization) that the federation rule targets.

Anthropic runs two checks on your identity provider's JWT before issuing it. One verifies the JWT against the issuer's JWKS, the public keys used to check signatures. The other compares the JWT with the federation rule's match conditions, such as a subject prefix, an audience, or exact claim values. All matchers configured on the rule must pass for the JWT to be accepted.